A root or intermediate certificate needs reissuing by your IT team if it lacks the marking of a certificate authority (CA) or if it does not permit server authentication. Reissuing is the first of two steps; the second is swapping the outdated copies out of your CA bundle. Follow this procedure when Claude Code fails to verify a TLS certificate and the error shows `INVALID_PURPOSE`.